**A twenty-minute video render in Claude Managed Agents**

Twenty minutes of rendering fits neither `bash` (about 5 minutes) nor a custom tool served by `EnvironmentWorker` or the session tool runner (325 seconds), and those limits stay in force with async tools on. Expose the render as a custom tool, run it in your own code with no helper, and send the result when it finishes. Such a call has no time limit. In Python, with `call` as the `agent.custom_tool_use` event:

```python
client.beta.sessions.events.send(session.id, events=[{
    "type": "user.custom_tool_result",
    "custom_tool_use_id": call.id,
    "content": [{"type": "text", "text": "Render finished."}],
    "is_error": False,
}])
```